The review-issue command in anthropics/claude-cookbooks has Claude sort each GitHub issue, based on its content, into one of six types:

1. **Spam/Noise**: gibberish, test posts, off-topic content or malicious intent
2. **Bug Report**: broken code, links or incorrect information in cookbooks
3. **Cookbook Proposal**: new content or significant additions
4. **Question**: usage, API behavior or a request for clarification
5. **Community Resource**: an external project or resource
6. **Duplicate**: the issue already exists or has been addressed

Classification is Step 2 of the command.